Visitors to a museum abandon its audio-guide question feature because answers arrive too slowly. The developer wants Claude to tune the app for speed with answer quality held steady, and mentions only the prompt, never saying whether settings or the model may change.

The `/claude-api hillclimb` workflow iterates on a Claude app against a fixed eval, and its goal can be lower latency or lower cost per request. For those two goals, model choice and API parameters (`effort`, `max_tokens`, caching) are usually the biggest levers. The scope agreed before the loop should therefore state explicitly whether each is in or out.

Here the developer might allow `effort`, `max_tokens` and caching changes and rule out a model switch, or allow everything. The recorded answer defines what is edited each round. A latency goal also requires `latency_s` in the `perf_fields` of `_state.json`; a cost goal requires `cost_usd`.